Lena wrote an error handler that reads a suggested replacement model from every Claude Fable 5 refusal. It worked on a sample response that a colleague shared, yet in her own test script, which sends plain requests with no backup model listed, the field is never there.

That is expected behavior in the Claude Messages API. `stop_details.recommended_model` is filled in under one set of conditions only: `fallbacks` are configured through server-side fallback (beta header `server-side-fallback-2026-06-01`), and the fallback couldn't execute because the fallback model was overloaded or its rate limit was exhausted. In that situation it names the model ID to retry directly, such as `"claude-opus-4-8"`.

On a plain classifier block with no fallbacks configured, the field is absent. Lena's handler should branch on `stop_reason: "refusal"` and treat `recommended_model` as optional rather than assume it exists.